**I keep hearing about Claude Managed Agents. Is it a desktop app that runs agents on my laptop?**

No. Claude Managed Agents is a suite of composable APIs for building and deploying cloud-hosted agents at scale, so the agents run in the cloud rather than on your own machine. Developers build against those APIs to create their own agents. Jess Yan, the product manager for Managed Agents, for example, writes custom agents on top of it using Claude Code. On release status, Managed Agents was in beta when Yan wrote her claude.com article "Product development in the agentic era," where she described it as "currently in beta."